# Briefing: where Zoom classic scope names can mislead

**Subject:** two places in Zoom's classic OAuth scopes (named permissions tied to APIs) where a scope's name does not predict its API list. Both come from the reference in the partner-built Zoom plugin for Claude, in anthropics/knowledge-work-plugins.

**1. Export scopes cover only export creation.** The single API under `whiteboard_export:write` (your own export data) and `whiteboard_export:write:admin` (the account's export data) is Create whiteboard export. Get whiteboard export generation status and Download whiteboard export appear under `whiteboard_content:read` and `whiteboard_content:read:admin`. Those two content scopes list five APIs each, and the lists match; the remaining three are List whiteboards sessions, List whiteboard sessions activities, and Download Whiteboards activity file.

**2. The workspace admin read scope omits one non-admin API.** For viewing workspace reservation information, `workspace:read` lists seven APIs. Six of them recur under the account-level `workspace:read:admin`: List workspaces, Get a workspace's reservations, Get a workspace reservation by reservationId, Get a desk assignment, Get a location's hot desk usage, and List workspace additional information with time range. The seventh, Get a workspace location floor map, is listed under `workspace:read` alone.

The admin scope reaches its total of 14 by adding eight APIs: Get a workspace, Get a workspace QR code, Get a workspace asset, Get all workspace assets, Get a user's workspace's reservations, Get Workspace Calendar Free/Busy Event, List released workspaces by timeout, and List workspace reservation questionnaires.

**What to check:** an app that creates and then downloads a whiteboard export spans both an export scope and a content scope, and an app that fetches floor maps finds that API under `workspace:read`.